**Default retry policy of the Anthropic Java SDK at a glance**

The default retry policy of the Anthropic Java SDK allows up to two retries, which makes three attempts in all for one Claude API request. It applies to these errors:

- Connection errors and timeouts
- 408 Request Timeout
- 409 Conflict
- 429 Too Many Requests
- 5xx server errors

No setup is required for this behavior. An `x-should-retry` response header of `true` or `false` overrides the status-based decision, and `maxRetries` on the client builder changes the count.